Before writing refusal-retry code for the Claude Messages API, compare the model ID in your requests with these ten: `claude-sonnet-5-5`, `claude-sonnet-5-6`, `claude-mythos-5-1`, `claude-mythos-5-2`, `claude-opus-5`, `claude-opus-5-5`, `claude-opus-5-6`, `claude-fable-5`, `claude-fable-5-1` and `claude-fable-5-2`. They are the models listed as supported for the feature that spares a retry on another model from paying to cache the conversation twice. That feature is fallback credit, in beta under `fallback-credit-2026-07-01`.